**Recovering groups that the identity provider leaves out**

An identity provider may leave groups out of a token refresh while still returning the groups claim from its userinfo endpoint. The Claude apps gateway rereads groups at each refresh, so the developer would end up with none. The gateway can take the groups from userinfo instead, as long as `oidc.google_groups` isn't set. To turn this on, give `oidc.userinfo_fallback` the value `true` in `gateway.yaml`.